**Allowing a version: the route for a scan result you dispute**

Allowing a version is how a Claude Enterprise organization lets a skill or plugin be used even though skill and plugin security scanning blocked it. A member who believes the scan got their upload wrong should ask someone in the organization who can allow the version past the scan. Those people are Owners, Primary Owners, and holders of a custom role with **Libraries** set to **Can manage**. The option exists only where the banner shows it, since some scan results can't be allowed.